Hardening a Claude Cowork deployment for an enterprise takes work in both the admin console and the organization's MDM (mobile device management) tool. An admin who opens the Capabilities settings in the console configures network egress allowlists there. The console's Connectors settings hold the desktop extension allowlists. The third security control is handled outside the console: the MDM tool is where mount controls are configured.